**What exactly does a Claude Code `PreToolUse` hook get when Claude is about to run a shell command? An example would help.**

It gets the common hook fields plus three event-specific ones: `tool_name`, `tool_input` and `tool_use_id`. A command hook reads all of it as JSON on stdin. For a Bash call that runs `npm test`, a shortened payload is:

```json
{
  "session_id": "abc123",
  "cwd": "/home/user/my-project",
  "hook_event_name": "PreToolUse",
  "tool_name": "Bash",
  "tool_input": {
    "command": "npm test",
    "description": "Run test suite",
    "timeout": 120000,
    "run_in_background": false
  },
  "tool_use_id": "toolu_01ABC123..."
}
```

To inspect the command itself, read `command` inside `tool_input`. Here `session_id`, `cwd` and `hook_event_name` are common fields, and the full payload carries others such as `transcript_path` and `permission_mode`.